A graduate student in a physics lab pasted in the `curl` command that fetches the newest Claude Desktop `.deb` for Linux (beta), and it stopped with `Remote file name has no length`. Nothing landed in the folder.

That command first looks up a package path in Anthropic's repository index, and this error means the lookup came back empty. There can be two causes. The index may not have been fetched, for instance because the network blocks `downloads.claude.ai`. Or the repository may have no package for the machine's architecture.

He should confirm that his network reaches `downloads.claude.ai`, then check the architecture:

```bash
dpkg --print-architecture
```

The output has to be `amd64` or `arm64`. Anthropic's repository publishes Claude Desktop packages for those two architectures only, so any other value explains the empty lookup.